Two pieces of news reach Priya, an in-house M&A lawyer, on the same morning a month after her company's acquisition closed. A counterparty has agreed to a consent by phone, and outside counsel has emailed a status document. She wants both recorded in the file that follows the deal's legal follow-up work.

The integration-management skill in Anthropic's corporate-legal plugin, from the claude-for-legal repository, handles both through Mode 4, called Update:

```
/corporate-legal:integration-management --update [--deal [code]]
```

The mode changes the post-closing integration tracker, `integration-tracker.yaml`, in one of two ways. In a manual update, the attorney tells Claude what changed, which suits the phone call. In an upload update, a workstream owner or outside counsel sends a status document and Claude parses it, which suits the email. The optional `--deal` argument takes the deal code.